**Q: Besides commands, agents, skills and hooks, what else does the enterprise-devops example plugin carry, and where?**

Three more top-level directories appear in this sample, the advanced example of the plugin-structure skill in Anthropic's plugin-dev plugin (anthropics/claude-plugins-official). `servers/` bundles the plugin's own MCP server code in `kubernetes-mcp/`, `terraform-mcp/` and `github-actions-mcp/`. `lib/` holds shared code in three subfolders: `core/` (logger.js, config.js, auth.js), `integrations/` (slack.js, pagerduty.js, datadog.js) and `utils/` (retry.js, validation.js). `config/` holds settings: `config/environments/` has one JSON file per environment (production.json, staging.json, development.json), and `config/templates/` has the YAML templates deployment.yaml and service.yaml.